**Examples in a Claude prompt**

Examples in a prompt are sample replies that show Claude the format and tone you want. On Claude Platform, adding a few of them is useful when a style is hard to put into words. The idea works like covering for someone's inbox: a coworker who answers email in your name can match your writing more easily after reading a few replies you actually sent than after reading a description of how you write. Claude uses the examples in a prompt in the same way.